**I launch Claude Code with custom MCP servers, a settings file and a fallback model. Will I have to set all that up again after running `/bg`?**

You won't. `/bg` (short for `/background`) moves the current Claude Code conversation into a background session, and configuration flags from the original launch carry through, so MCP servers, settings, and the fallback model remain in effect. These flags carry:

* `--mcp-config` and `--strict-mcp-config`
* `--settings`
* `--setting-sources`
* `--add-dir`
* `--plugin-dir`
* `--fallback-model`
* `--allow-dangerously-skip-permissions`

Directories that you added partway through the session with `/add-dir` come along too. The last flag keeps `bypassPermissions` mode reachable but grants nothing new, since that mode still needs your recorded acceptance of the bypass disclaimer. Agent view (`claude agents`), where the session then appears, is in research preview.